**Deciding whether to allow a bastion for Claude Desktop**

Before permitting a bastion (jump host) for Claude Desktop's SSH remote sessions, ask whether users should be able to run sessions on that machine itself. Permission to pass through it comes with permission to start a session on it, and your inference credential goes to that session wherever Claude Desktop passes one. If running sessions on the bastion isn't acceptable, leave it out of `sshHostAllowlist`.